**Q: If I score a middle school math lesson with the k12-teacher-skills rubrics and hit a criterion marked `K-5`, I assume the lesson just fails that row. Yes?**

No, that row is skipped. In the evaluation rubrics of the GitHub repository anthropics/k12-teacher-skills, a criterion with a non-empty `Conditional` field, such as `K-5` or `ELA-Gr8+`, applies only when that condition is met. When the condition isn't met, the criterion is skipped and is not counted as failed. The evals README gives two examples. A criterion requiring CGI-style number talk structures applies to K-5 math only, so it would not be held against a middle school lesson. A criterion requiring source range applies to social studies but not to ELA.